Claude in Claude Code Desktop can fold an iPhone Duo simulator on request while it's shown in the iOS Simulator pane, the live view of Apple's simulator that sits beside the conversation. You can ask for any of the three poses (closed, half open, or open), or for a half-open hinge angle from 1 to 179 degrees. This works in the pane's public beta on macOS, provided you have Claude Desktop v4.29.0 or later and Xcode 27.1 or later with its iOS simulator runtime.